# Path or ID? A reference card for `ant apply` files

Files synced by `ant apply` (Anthropic's `ant` CLI, 2.18.0 or later) describe Claude Managed Agents resources that point at each other. The form of each pointer depends on its target.

| Target | Write | Example |
|---|---|---|
| A skill directory, from an agent | Relative path | `skills: [../skills/pr-summary]` |
| A managed agent, from a deployment | Relative path | `agent: ../agents/summarizer.md` |
| A managed environment, from a deployment | Relative path | `environment_id: ../environments/cloud.yaml` |
| A resource that no file manages | Its ID | `agent_01...`, `env_01...` |
| A vault, in a deployment's `vault_ids` | Its ID, always | `vlt_...` |

**Paths bring ordering with them.** `ant apply` applies the referenced files as well, works in dependency order and substitutes the IDs. `environment_id` takes a path despite its name.

**Paths start from the naming file.** This shows in the one-directory-per-agent layout, where `agents/<agent-name>/agent.md` sits beside `environment.yaml`, `vault.yaml` (with `type: vault`) and `deployment-<name>.yaml`, and a file named only for its kind takes the directory's name. The agent file is one level deeper there, so a skill at the repo root needs an extra `../`:

```yaml
# frontmatter of agents/reviewer/agent.md
skills: [../../skills/pr-summary]
```

**Vaults break the pattern.** Even with `vault.yaml` in the same directory as the deployment, `vault_ids` won't take its path. Apply the vault in an earlier run, copy the `vlt_...` ID out of `claude-lock.json` (where `ant apply` records IDs), and write that.

**Other values pass through.** Anything that is neither such a path nor an ID is sent as written.